Priya coaches new elementary teachers and has watched vocabulary lists on tiered worksheets slowly diverge from the lesson plan as people edit one copy and forget the rest. She wants to know how Claude's differentiated sets avoid keeping several copies.

Anthropic's k12-lesson-differentiation skill builds its teacher plan and three tier documents from one file, `differentiation.json`. Anything that appears in more than one document is registered once in the file's `shared` block, under a key the author chooses. That covers the standard, the task set, the exit ticket, vocabulary, sentence supports and misconceptions. Each document then pulls the content in by key:

```json
{"type": "from_shared", "key": "exit_ticket"}
```

With a single registered version that every document points to, the plan and the tiers cannot drift apart.